**Can Claude Code put its review notes straight on my PR? Some of our repos are on GitHub and some on GitLab.**

It can, with the `--comment` flag on `/code-review`, the Claude Code command that reviews changes for correctness bugs. Claude posts the findings as part of the review, and the format depends on the host. On a GitHub pull request, the findings appear as inline comments. On a GitLab merge request, they're posted together as a single note, so don't expect line-by-line comments there.

Flags come before the target, so reviewing pull request 1234 and posting the findings looks like this:

```text
/code-review --comment 1234
```